**Getting rid of a Message Batch that is still running**

Suppose a Message Batch submitted to the Claude API is still being processed and you no longer want it. It can't be deleted in that state, because deletion is allowed only once a batch has finished processing. The required first move is to cancel it. Deletion comes afterward, through the Message Batches API endpoint that the beta API reference calls Delete a Message Batch, `DELETE /v1/messages/batches/{message_batch_id}`.